A support engineer, Noor, built a help bot on the Claude Messages API that searches the web. She wants its results to come only from her company's documentation site, and her first draft lists the wanted site and the unwanted forums in the same tool entry.

The `web_search_20250305` tool has two optional filters, each an array of strings. With `allowed_domains`, only the listed domains are included in results. With `blocked_domains`, the listed domains never appear in results. The two fields cannot be used together, so Noor has to pick one. Since she knows exactly which site she wants, the allow list is the right choice, and it already leaves the forums out:

```json
{
  "type": "web_search_20250305",
  "name": "web_search",
  "allowed_domains": ["docs.example.com"]
}
```

To search broadly and exclude a few sites, she would send `blocked_domains` alone.